An engineer maintaining a customer support bot uses one shared client for everything. To let the bot create PDFs, she turned the feature on once when constructing the client, and now even plain question-and-answer calls are affected. The Skills cookbook's CLAUDE.md in anthropics/claude-cookbooks warns about this: putting the Skills beta in `default_headers` affects all requests and requires code execution on every one of them. The fix is to pass the betas per request with the `betas` parameter.

```python
# ❌ Wrong (affects all requests)
client = Anthropic(default_headers={"anthropic-beta": "skills-2025-10-02"})

# ✅ Correct (per-request)
response = client.beta.messages.create(
    betas=["code-execution-2025-08-25", "files-api-2025-04-14", "skills-2025-10-02"],
    ...
)
```

She removes the header from the client and adds the three betas only to the requests that use Skills to generate documents.